The developer of a recipe-publishing tool has a private signing key for her agents. The partner gateway's owner asks where to fetch the matching public keys, and she was about to write the JSON files by hand.

Self-hosted Claude Managed Agents generates those files for agent identity, the feature in which the server signs tokens that name agents. The `export-issuer` command takes the issuer URL (where the keys are published) and the key file:

```bash
CMA_AGENT_IDENTITY__ISSUER=https://agents.example.com \
CMA_AGENT_IDENTITY__KEY_FILE=./agent-identity/signing-key.pem \
  ./cma-server export-issuer -out issuer-files
```

It writes the public keys to `issuer-files/.well-known/`. She then serves the `issuer-files` directory at the root of the issuer's hostname, here `agents.example.com`, with the content type `application/json`. The gateway fetches the keys from the issuer URL and checks her agents' tokens against them.